A records manager finishes moving to a new computer and finds her conversations intact, but the skill she saved for formatting reports is switched off, and so is her scheduled task. She suspects the transfer failed.

It worked as designed. In Claude Desktop connected to Claude for Government, importing a zip file that you exported from your old computer prompts a question about whether the file is your own. Choosing Import as my own brings your conversations, along with their files and Claude's memory. Skills you saved, plugins you uploaded, and scheduled tasks also come along if your organization allows them, but they arrive turned off. A skill teaches Claude one task your way, and a plugin packages skills and commands. The move itself is an optional feature that an administrator can turn on.